Customers of a bicycle repair shop message in with a question and a picture of the broken part. Some attach phone photos or screenshots, and others paste a link. The developer is pricing a separate image-labeling service to turn pictures into words before calling Claude Opus 5.6.

That extra step is unnecessary, because Claude reads images as well as text in Messages API requests, a capability called vision. The picture goes in an `image` block beside a `text` block in the `user` message's `content` array.

Two source types cover both kinds of customer: `base64` carries the encoded file inside the request, and `url` points to the image's address. The supported media types are `image/jpeg`, `image/png`, `image/gif` and `image/webp`. An attachment in some other format can be converted to one of those four before it is sent.